An in-house counsel at a shipping company faces a dispute that will go before an international tribunal rather than a national court. She wonders whether any research service in the Claude marketplace was designed for that kind of proceeding specifically, instead of for legal work in general.

Jus Mundi presents itself as that option. In its Claude marketplace listing for Jus AI by Jus Mundi (Light Mode), the company calls itself "the only platform purpose-built for international arbitration". It says users can find the right precedents faster and build stronger legal strategies with it. These are Jus Mundi's own descriptions of its product, including the word "only". If the counsel wants to try it on her case, she can add it to Claude from the listing with the "Add to Claude" button.